A program that collects activity events from across a Claude Console organization can't get them with an `org:admin` token. Those events come from the Activity Feed of the Compliance API, which the token doesn't read. The credential for that job is a Console Admin API key, created after the Compliance API has been enabled.